`mcp-client-2026-09-15` is the beta header to add alongside `inline-tools-2026-09-15` when an MCP connector server is introduced by value in a conversation. With both headers, the `definition` in a `tool_addition` block (sent in an appended `role: "system"` message) can be an `mcp_toolset`. The server's connection details do not move into the message: they stay in `mcp_servers`. The MCP header is offered on the Claude API and Claude Models on Google Cloud (Anthropic managed).